**Troubleshooting: `404` when requesting a claude.ai project's tags**

**Symptom.** A request to the project tag endpoints (beta) made with an Admin API key returns `404`, yet colleagues say they still work in the project.

**Likely cause.** A project in the new projects experience can be protected with trusted devices, which means people can use it only on a device they have registered as trusted. An Admin API key has no tie to any device. Requests for a protected project's tags therefore fail with the very same `404` that a deleted project produces.

**How it became protected.** Look at Require trusted devices, under Remote sessions on the Capabilities page in claude.ai Organization settings. While that setting is on, a private project that someone creates on a trusted device can be protected from the start.

**What won't help.**

- Turning Require trusted devices off does not lift the protection from such a project.
- Querying for protection status is not possible, because no API shows which projects are protected.
- Reading the error won't separate the two cases, since protection and deletion return the same one.

**What happens to the tags.** A protected project keeps them. A sync job should not take a `404` as proof that the project is gone or that its tags were removed.

**Other things to check.**

- *Kind of project.* This protection applies to the new projects experience. For those projects, the `claude_project_id` field in a project tag response holds the project's `chan_` ID, so a stored earlier response can tell you whether the project belongs to that kind.
- *Key.* If your Claude organizations are linked under a parent organization, each needs a separate Admin API key. Confirm that the request used the key for the organization the project lives in.